**Requests, Tokens and Your spend**

**Requests**, **Tokens** and **Your spend** are figures on the User profiles page of the Claude Console (`https://platform.claude.com/customers/user-profiles`), seen by the organization that runs the app. Under Linked billing (Claude Platform OAuth, beta), a Claude API request billed to a customer adds to the first two and is excluded from **Your spend**. The page updates about once an hour, although an individual request can take a few hours to show up.